Gareth wants Claude's help only for the few months around a second opinion on his back. At the consent screen he notices two separate authorizations and wonders how long he is committing for.

Setup of the HealthEx connector, open to Claude Pro, Max, and Ultra users in the United States, asks for both after identity verification. The first lets HealthEx access his records on his behalf for up to 1 year. The second lets Claude connect to his data for up to 1 year, for any conversations that access the HealthEx MCP server, which is the server behind the connector.

Neither one binds him for the full period. Gareth can withdraw consent at any time, and he can disconnect the HealthEx connector at any time, for example once the second opinion is behind him.